A university astronomy group has a compute cluster that idles most afternoons. Its research programmer would like an autonomous assistant to sort telescope logs on those machines, and she has started sketching a home-grown loop because she assumes Anthropic's agent feature runs only in Anthropic's cloud.

Claude Managed Agents, currently in beta, lets her choose. The choice lives in the environment, which is the configuration for where sessions (running agent instances doing a task) execute. An environment can be a cloud sandbox that Anthropic manages, or a self-hosted sandbox on your own infrastructure.

For the cluster, she configures the environment as a self-hosted sandbox and starts her sessions within it. The model, system prompt and tools are defined separately in the agent. A group with no hardware of its own would pick the Anthropic-managed cloud sandbox.